**What's the exact JSON to make worktrees start from my local HEAD?**

I know Claude Code has an option for branching worktrees off my current commit instead of the remote's default branch. I just need the syntax.

Add this to your Claude Code settings:

```json
{
  "worktree": {
    "baseRef": "head"
  }
}
```

The setting is named `worktree.baseRef`, written as a `baseRef` key nested in a `worktree` object. With the value `"head"`, new worktrees branch from your local `HEAD` and include commits you haven't pushed. It affects subagent worktrees as well, because they use the same base as `--worktree`. Without this entry the value is `"fresh"`, which branches from the default branch on the remote.